An esports broadcaster wants Claude API match recaps on screen within two seconds of the final whistle. The producer has also ruled out any higher cost per recap and any drop in quality. After testing, the developer finds that no permitted change reaches two seconds.

Limits on a latency optimization can conflict like this, leaving little to gain or putting a target out of reach. `/claude-api latency-optimize` says so plainly and then shows what relaxing each limit would buy: how the wait changes if cost per task may rise, for instance to double today's, and how it changes if a lower eval score is accepted. Figures are measured where the testing budget allowed, and the rest are labeled estimates.

No limit is loosened automatically. That decision belongs to the user, so the developer takes the figures to the producer, who can pay more, accept lower scores or revise the target.